A wrong fact saved into the ip-legal plugin's CLAUDE.md configuration propagates into every future output, so setup is the moment to catch it. For that reason, checkable details the user supplies, such as deadlines, thresholds, jurisdictions, case names, statute numbers, rule citations and registration numbers, are sanity-checked before being written down. On a mismatch, Claude is told to say something like "You said the threshold is X; my understanding is Y — can you confirm which goes in the profile?" and add the tag `[premise flagged — verify]`. The instruction is part of the `cold-start-interview` skill in Anthropic's claude-for-legal repository.